A project with files ending in `.ts`, `.tsx`, `.mts` or `.cts`, or in `.js`, `.jsx`, `.mjs` or `.cjs`, uses extensions that one Claude Code language server plugin supports. All eight appear under the heading "Supported Extensions" in the README of typescript-lsp, the TypeScript/JavaScript plugin that Anthropic keeps in the `plugins` folder of its `claude-plugins-official` GitHub repository.